**My manager handed me a ticket that just says "develop the Inference hooks integration" for our Claude Enterprise organization. I've never touched this. What am I supposed to be building?**

Your deliverable is the AI security server, the HTTPS endpoint that receives what your organization chose to check and returns an allow or deny verdict before Claude processes it. The work has three parts:

- **Request and verdict schemas:** the format of what arrives and of the verdict you return.
- **Signature verification:** checking signed requests with your organization's signing secret.
- **Operational semantics:** how the exchange behaves in operation.

Host it at an `https://` URL on port 443, publicly routable and reachable without redirects. Anthropic's network policy blocks ngrok and similar reverse tunnels, so don't test through one. Inference hooks are available only to Claude Enterprise organizations.